A process on a VM Scale Set instance, or on a single Azure VM, fetches its managed identity token from a local endpoint before federating with the Claude API. It sends the `Metadata: true` header and specifies `api-version=2018-02-01` in a request to `http://169.254.169.254/metadata/identity/oauth2/token`. The Microsoft Entra JWT it receives is what gets exchanged for an Anthropic access token. App Service, Functions and Container Apps can't reach this endpoint, which belongs to the Azure Instance Metadata Service (IMDS).